Leaving geography out of an agent's definition in Claude Managed Agents hands the decision to the workspace: each model request follows the workspace's default inference geo. Workspace-level configuration matters in a second way too, since Managed Agents honors the workspace geo chosen in the Claude Console for data at rest and endpoint processing. To give an agent its own inference location, add a pin to its model configuration through `inference_geo`.